A construction firm's developer attaches a shared Claude setup to a site-planning Slack channel, then reads what applies in that channel to confirm the shared guidance arrived. It isn't there. Separately, his helper that blanks guidance by sending a single space works on channels but fails on the shared setup.

The Claude Tag API (beta, Claude Enterprise organizations only) treats the two kinds of instructions differently. The shared setup is a Bundle, and a Bundle's instructions never appear in a channel's or workspace's settings, even in a read of what applies in a channel. They are held on the Bundle object, so that is where to check them.

Accepted values differ too. Text with no visible character clears a channel's or workspace's instructions, but non-empty text of that kind returns `400` for a Bundle. To clear a Bundle's, send `instructions` as an empty string.